**`GH_TOKEN` and Claude Code's single sign-on warning**

`GH_TOKEN` can hold the personal access token you authenticate to GitHub with. If you use it and Claude Code's `/install-github-app` wizard shows `Single sign-on authorization needed`, the token isn't authorized yet for the repository's organization, which enforces SAML single sign-on. Fix it on GitHub:

1. Open github.com/settings/tokens.
2. Select **Configure SSO** on the token.
3. Authorize the organization.

With that done, run `/install-github-app` in Claude Code once more.